Gabriel's engineering team at a freight broker reaches Claude through AWS and authenticates with AWS credentials. He found a sample for reading a Managed Agents thread's history, but it uses an Anthropic API key as a bearer token.

On Claude Platform on AWS, the beta List Session Thread Events endpoint has its own host, and the request is signed with curl's `--aws-sigv4` option:

```bash
curl https://aws-external-anthropic.$AWS_REGION.api.aws/v1/sessions/$SESSION_ID/threads/$THREAD_ID/events \
    -H 'anthropic-version: 2026-10-21' \
    -H 'anthropic-beta: managed-agents-2026-04-01' \
    --aws-sigv4 "aws:amz:$AWS_REGION:aws-external-anthropic" \
    --user "$AWS_ACCESS_KEY_ID:$AWS_SECRET_ACCESS_KEY" \
    -H "x-amz-security-token: $AWS_SESSION_TOKEN" \
    -H "anthropic-workspace-id: $ANTHROPIC_AWS_WORKSPACE_ID"
```

The region appears in both the hostname and the signing string. Gabriel passes his access key ID and secret through `--user`, his session token in `x-amz-security-token`, and his workspace ID in `anthropic-workspace-id`.